**Q: I'm a solo developer on the Pro plan. I assumed security scanning in Claude Code was an enterprise-only thing. Am I locked out?**

You have access. The automated security review features, meaning the `/security-review` command and the GitHub action that reviews pull requests, are available to all Claude Code users. That includes people on the individual paid plans (Pro, Max, or Ultra). It also includes individual users and enterprises who use pay-as-you-go API Console accounts. A Pro subscription is therefore enough: open a Claude Code session in your project and run `/security-review` to check your code for vulnerabilities.